**Claude runs its code in a sandbox, so our data can't leak no matter what the network setting is, correct?**

That overstates what the sandbox does. When Claude executes code or creates files, the work happens in an isolated, sandboxed container that is separate from your systems. With network access enabled, however, a potential risk remains: prompt injection or another attack could theoretically trick Claude into sending data to external servers. Disabling network access reduces that risk, because code in the sandbox can then no longer send data out. Even so, the protection covers sandbox code only, since connectors and artifacts can still send data.